**From First Pulse to Weekly Schedule: A Sequence for a Shopify Merchant**

This sequence traces how an owner who sells through Shopify might move from a single report to a weekly rhythm under the business-pulse skill. The skill belongs to Anthropic's Small Business plugin, found in the GitHub repository anthropics/knowledge-work-plugins, and the report it produces is called the pulse.

**The first pulse.** The report is built from whatever the owner has connected and degrades gracefully where tools are absent. The skill's "More sources" reference adds Shopify and the accounting ledger as inputs. With Shopify connected, the Revenue & Sales section receives orders and revenue for today and the trailing 7 days. The Watch List receives fulfillment status, refunds and returns, and low-stock alerts on moving products.

**After a pulse the owner finds useful.** This is the point at which the skill tells Claude to offer a cadence, meaning a recurring schedule. The offer is made once and is not repeated.

**Monday, the start of the week.** If the owner accepts the Monday preset, it delivers a full pulse that looks forward, covering what's coming and what needs attention. It should open with the week's commitments and the single most important thing to act on.

**Friday, the end of the week.** The Friday preset is a recap of what moved, what closed, and what slipped. Its opening should set what actually happened against what was expected.

One skill produces both reports, yet it treats them as different documents. By its standard, a Friday recap that reads like the Monday brief is a Monday brief delivered on the wrong day.